**A lead agent that gains workflows without asking (Python)**

The Python call below never mentions workflows, yet the Claude Managed Agents (beta) agent it creates can run many agents in the background through dynamic workflows until they are turned off. It can also delegate to two existing agents:

```python
lead_agent = client.beta.agents.create(
    name="Engineering Lead",
    model="claude-opus-5-6",
    system="You coordinate engineering work. Delegate code review to the reviewer agent and test writing to the test agent.",
    tools=[
        {"type": "agent_toolset_20260401"},
    ],
    multiagent={
        "type": "multiagent_20261001",
        "subagents": {
            "type": "enabled",
            "predefined_agents": [
                {"type": "agent", "id": reviewer_agent.id},
                {"type": "agent", "id": test_writer_agent.id},
            ],
        },
    },
)
```

The workflow default comes from the type `multiagent_20261001`, which Amazon Bedrock does not accept, and the delegation targets come from `subagents.predefined_agents` in the `multiagent` argument.